After ten minutes of clicking through options inside the Claude window, a marketing coordinator still can't find where to add the program that lets Claude reach her files. She is looking in the wrong place.

Local Model Context Protocol (MCP) servers, programs on her computer that give Claude tools, are configured from a Claude Desktop window that is separate from her Claude account settings. To get there:

1. Click the Claude menu in the system's menu bar (on macOS, the top menu bar), not the settings within the Claude window.
2. Select "Settings...".
3. Open the "Developer" tab in the left sidebar.
4. Click "Edit Config".

The button opens the existing configuration file, `claude_desktop_config.json`. If she has never had one, "Edit Config" creates it, so she doesn't need to make the file by hand.